Among the approval gates of canva-creator, a skill in Anthropic's small-business plugin, three concern what happens before designs are generated. No Canva calls are made for email rows, and the calendar's `Path` column is re-checked before every API call. The owner sees and approves the total design count at pre-flight, before Stage 1 begins. Checkpoint 1, the calendar approval, is never skipped, because generating before the calendar is approved is the skill's largest source of wasted work.